`stream.attachShareView(userId)` is the recommended way to receive a screen share in the Zoom Video SDK for Web, available in SDK 2.2.10 and later. It is VideoPlayer-based: the awaited call returns a VideoPlayer element, and the app appends that element to a container. It is called when the `active-share-change` event reports a `state` of `'Active'`.

```javascript
client.on('active-share-change', async (payload) => {
  const { state, userId } = payload;
  if (state === 'Active') {
    const element = await stream.attachShareView(userId);
    document.getElementById('share-container').appendChild(element);
  }
});
```